**Q: TTL for `requestState` in Claude connector uploads?**

About an hour, or about two hours if you return several upload targets. `requestState` is the string that your MCP server issues with an upload request and that Claude sends back on the second tool call, under the experimental `io.modelcontextprotocol/files` extension.

Set the lifetime together with that of your targets, the URLs that receive the bytes. Each target has to stop working before `requestState` expires. Targets also have a minimum: 20 minutes after you return the URL, or 75 minutes with several targets. A single URL that lasts 30 minutes with a `requestState` that lasts an hour meets both rules.